A polling loop at a dental-office receptionist service has been waiting a quarter of an hour for a downgraded customer's status to clear. It has no timeout, so it keeps retrying.

The loop reads `programs.efs` (`Programs.Efs` in C# and Go) on the customer's user profile, after the service removed the eligibility mark for Enterprise Frontier Safeguards (EFS) on Claude Platform. That field usually becomes `null` within seconds. The useful cutoff is 10 minutes: if a value is still there, some EFS features might still be in effect, and the service should contact its Anthropic account team.

One other explanation exists. If Anthropic also approved the customer's own application, the field can keep its value or regain it later, because removing the platform's mark doesn't end that approval. In that case, moving the traffic is what ends EFS through the platform.